The low-level `Server` from `mcp.server.lowlevel` is the Python class to use when an MCP server behind a Claude connector receives file uploads. The code below was run with `mcp` 2.3.0. It advertises uploads through the experimental `io.modelcontextprotocol/files` extension, which may have breaking changes. You define `list_tools`, `call_tool`, `AUTH` and `TOKEN_VERIFIER` yourself. Keep the last two, because without them a call with no token reaches your tool.

```python
from mcp.server.lowlevel import Server
from mcp.server.transport_security import TransportSecuritySettings

FILES = "io.modelcontextprotocol/files"

server = Server("example", on_list_tools=list_tools, on_call_tool=call_tool)
server.extensions[FILES] = {"upload": {}}
app = server.streamable_http_app(
    json_response=True,
    transport_security=TransportSecuritySettings(allowed_hosts=["mcp.example.com"]),
    auth=AUTH,
    token_verifier=TOKEN_VERIFIER,
)
```